`references/math.md`, titled "Math — lesson pedagogy", is a reference file in Anthropic's GitHub repository anthropics/k12-teacher-skills. Its full path is `plugin/skills/k12-lesson-plan-creation/references/math.md`. The `k12-lesson-plan-creation` skill loads it when the subject of a lesson is math. That skill builds classroom-ready, standards-aligned lesson plans, optionally aligned to a teacher's curriculum, and it is one of four agent skills included with Claude for Teachers. The other three are `k12-lesson-differentiation`, `k12-lesson-prep` and `k12-check-for-understanding`.